Claude Opus 4.7 marks a dividing line for converting tokens to words, because it introduced the current Claude tokenizer. On that tokenizer, 1M tokens corresponds to roughly 555k words, or 2.5M Unicode characters. Claude models that came before it fit about 750k words in the same 1M tokens. All of these conversions are approximations.